Thinking blocks sent back to the Claude API get lenient treatment in three cases. A block that `max_tokens` cut off is accepted when a `user` message comes after it. Text added to an empty block is ignored. With adaptive thinking, an assistant message that has no thinking block at all is valid, and this covers history produced by a model or a setting that didn't think.